In a campground host's assistant, removing last season's notes returns an empty response whether or not the file was ever there. The assistant can't tell a completed cleanup from a mistyped name. It uses the memory tool on the Claude API, where the application runs each file operation under `/memories` and answers in a `tool_result` block whose text Claude reads.

For the `delete` command, two strings are recommended. Success gets `"Successfully deleted {path}"`, which here would be `Successfully deleted /memories/season_notes.txt`. A path with no file or directory behind it gets `"Error: The path {path} does not exist"`, sent as an error:

```json
{
  "type": "tool_result",
  "tool_use_id": "toolu_01C4D5E6F7G8H9I0J1K2L3M4",
  "content": "Error: The path /memories/season_notes.txt does not exist",
  "is_error": true
}
```

Different wording is allowed if the application needs it.